A workshop facilitator who codes on the side has built a brainstorming app for Zoom. When she hosts, she wants to open the app as a shared experience for the whole meeting, show its screen as well, and have the app notice when the shared session changes state.

The Zoom plugin for Claude in Anthropic's knowledge-work-plugins repository shows how in its Collaborate mode example. Collaborate mode is the Zoom Apps feature for real-time shared app state, and the host is the one who starts it:

```javascript
await zoomSdk.startCollaborate({
  shareScreen: true  // Also share the app screen
});

zoomSdk.addEventListener('onCollaborateChange', (event) => {
  console.log('Collaborate state changed:', event);
});
```

Passing `shareScreen: true` also shares the app screen. The `onCollaborateChange` listener receives collaborate state changes. In the example, both `startCollaborate` and `onCollaborateChange` are listed among the capabilities given to `zoomSdk.config()` beforehand.